Adding a state guard, checking state before parsing, gating the dispatch, and recording the crossing are examples of the smallest change that would fix a finding. Claude names that direction but does not design or apply it. The findings concerned are unintended-early items, state-ordering gaps, and boundary bookkeeping defects. Code that must run before its boundary, classed intended-early, cannot be relocated, so it leads the audit-attention list and gets scrutiny matched to its exposure. This split is set by the early reachability audit of the attack-surface-analysis skill in the Claude Security plugin for Claude Code.